A nonprofit's grant-drafting agent runs on Claude Managed Agents and consults a second model for guidance while it works. The developer upgrades the agent's main model to `claude-fable-5-2` and is about to mark the ticket done.

One more name needs changing. The second model is the agent's advisor, and it has its own `model` value. A Claude Fable 5.2 executor, meaning the model doing the agent's work, accepts only Claude Fable 5.2 or Claude Mythos 5.2 as its advisor. When the agent's model changes to either 5.2 model, the advisor's `model` is set to `claude-fable-5-2` or `claude-mythos-5-2` at the same time. The Mythos option is limited to organizations verified through Anthropic's verification programs.

Managed Agents also has its own steps for moving an agent to a new model. The developer follows those, since the Claude Fable 5.2 migration guide covers Messages API code.